Seven hours is how long an autonomous refactoring session at Rakuten ran, and Anthropic pointed to it as a demonstration of sustained technical work without human intervention. The figure is an example rather than a fixed limit, since duration varies with task complexity and project requirements. It supports Anthropic's broader claim that agentic coding tools can keep context and build on earlier work over long stretches, a category that includes Claude Code.